**Q: If I attach `AnthropicFullAccess`, every public Claude API endpoint should work on Claude Platform on AWS, right?**

Only the endpoints that the platform supports will work. Claude Platform on AWS controls access through AWS IAM and maps each of its routes to an action in the `aws-external-anthropic` namespace, such as `POST /v1/messages` to `CreateInference`. A public Claude API route that has no entry in this route-to-action mapping is not available on Claude Platform on AWS, and the gateway denies the request. `AnthropicFullAccess` grants `aws-external-anthropic:*`, meaning all of the actions, but an unmapped route remains unavailable whichever policy you attach.